**Setting up a token budget for a long Claude Opus 5.6 task. Which starting values and request options does that pattern use?**

The pattern relies on threshold compaction, the Claude Messages API beta that summarizes context at a token count you choose. One `compact_20260112` edit holds both the trigger and the pause flag. This Python example compacts at 100,000 input tokens, budgets 3,000,000 tokens overall, and starts its counter at zero:

```python
TRIGGER_THRESHOLD = 100_000
TOTAL_TOKEN_BUDGET = 3_000_000
n_compactions = 0

response = client.beta.messages.create(
    betas=["compact-2026-01-12"],
    model="claude-opus-5-6",
    max_tokens=16000,
    messages=messages,
    context_management={
        "edits": [
            {
                "type": "compact_20260112",
                "trigger": {"type": "input_tokens", "value": TRIGGER_THRESHOLD},
                "pause_after_compaction": True,
            }
        ]
    },
)
```

If you pick another threshold, the trigger `value` must be at least 50,000 tokens.